An esports tournament organizer wants a checklist for its on-call volunteers, because Claude lost access to the bracket server and the log offered only two words: `invalid credential`.

That message comes from the tunnel client of a Claude Enterprise MCP tunnel, the component that connects to Anthropic's tunnel endpoints. It has five causes, each with its own fix:

| Cause | Fix |
| --- | --- |
| The connect token is another tunnel's | Replace the connect token |
| The tunnel ID differs from the tunnel's page | Correct the tunnel domain or ID |
| The tunnel is archived | Create a new tunnel |
| It's a research preview tunnel for chart 2 or earlier, marked "This is a beta tunnel" | Upgrade from research preview |
| The plan or compliance configuration rules out tunnels | Contact the Anthropic account team |

Replacing the token addresses only the first row.